**Test plan: simulating an unavailable encryption key in a Plugins API client (Python)**

A client for the Claude Enterprise Plugins API should behave sensibly when the organization's customer-managed encryption key is unavailable. The helpers below take an already parsed HTTP status, `error_code`, and version object.

```python
KEY_CODES = {"cmek_key_disabled", "cmek_key_network_blocked"}

def is_key_error(status, error_code):
    return status == 400 and error_code in KEY_CODES

def release_notes_state(version, key_available):
    if version["release_notes"] is not None:
        return "present"
    return "absent" if key_available else "unknown"
```

**Case 1: both codes.** Two error codes signal the outage, and both use status `400`. Assert that `is_key_error` returns `True` for each. Assert `False` for `(400, "scan_failed")`, which shares the status but means that a content scan blocks the version.

**Case 2: both upload paths.** Creating a plugin (`POST /v1/organizations/plugins`) and creating a version (`POST /v1/organizations/plugins/{plugin_id}/versions`) need the key. Mock each one returning each key code, and check that the client reports the upload as failed.

**Case 3: a 503.** Any of the affected requests can return `503` during the outage as well. Because `is_key_error` returns `False` for that status, confirm that a separate branch handles it and does not count it as success.

**Case 4: a successful list with blank fields.** Read and list calls normally still succeed, yet the encrypted fields can be `null` on every plugin and version returned. Build a fixture in which all versions have `release_notes` set to `None`, pass `key_available=False`, and assert `"unknown"` for each. A result of `"absent"` would be a bug, since such a `null` does not show that no notes were declared.